**`capp_`, `btgt_`, `apc_` and `apr_`**

`capp_` opens the ID of a Bundle in the Claude Tag API, and three more prefixes mark resources tied to a Bundle. Each value appears as the `id` on its resource and fills one placeholder in endpoint paths.

| Prefix | Resource | Path placeholder |
| --- | --- | --- |
| `capp_` | Bundle | `{bundle_id}` |
| `btgt_` | Bundle target | `{target_id}` |
| `apc_` | Bundle credential | `{credential_id}` |
| `apr_` | Domain entry | `{domain_id}` |

The Claude Tag API is in beta, and only Claude Enterprise organizations have access.